**Q: My provisioning job may call Set Up Slack Channel twice for the same channel. Will the second call fail with a conflict or wipe the settings already there?**

Neither happens. In the Claude Tag API (beta, Claude Enterprise organizations only), Set Up Slack Channel on a channel that is already set up returns that channel. Any settings included in the request are applied, and the settings that you leave out keep their current values.

The status is `200`, which is also what a brand-new setup returns. The status code therefore won't tell you whether the call created the record or found an existing one. Be careful about what the repeat call sends, because those settings do get applied to the existing channel.